**Can I log Claude Tag path patterns from the Activity Feed?**

*I'd like a changelog of the path patterns on each domain entry in our Claude Tag Bundles. I see `path_pattern_count` on the rule events. Is there a sibling field with the strings?*

There isn't. On `ccr_agent_proxy_rule_created` and `ccr_agent_proxy_rule_updated`, `path_pattern_count` is just the number of path patterns in the entry, and no rule event or credential event holds the text of a path pattern or path prefix.

Comparing two events with the same `rule_id` can show the number going from 2 to 3, for example, but rewording an existing pattern won't show in that comparison. To get the current strings, read the domain entry itself. The Claude Tag API is in beta, and only Claude Enterprise organizations can use it.